**Q: Our workspace has a customer-managed encryption key, and the Claude Messages API just returned `cmek_key_unreachable`. Has the key been disabled?**

This code doesn't say so. On the Claude Messages API (`POST /v1/messages`), `cmek_key_unreachable` (HTTP 503) means the workspace's customer-managed encryption key could not be reached. Start by retrying the request. If the error continues, check that the key is available in your key management service, or contact Anthropic support.

A disabled or revoked key has its own code, `cmek_key_disabled` (HTTP 400), which is fixed by re-enabling the key and retrying. A third code, `cmek_key_network_blocked` (HTTP 400), means the key management service's network access controls blocked the request, while the key itself may be healthy.